**Q: I've written a few of these AI disclosures and usually say "I reviewed the output." How much more detail does the review part need?**

It needs specifics. In an AI diligence statement (an acknowledgment of AI's role in your work, paired with your responsibility for it), this element covers both what you reviewed and your general involvement. Explain how you drove the process with a tool such as Claude, how you gave it feedback, and how you supplied the right context. Then describe your verification. Say whether you fact-checked claims against primary sources, cross-referenced statistics, or had a colleague review the output. List only checks you really performed, because the statement is itself a claim about your process and has to be accurate.